Greeting cards from an e-card startup come out of the model as an HTML layout plus an SVG illustration, and the designers want to judge them by eye. The developer's first attempt pasted both into the review page, where one card's styles recoloured the whole table.

Custom pages in the Claude API eval and hillclimb workflow, meaning pages built beyond `report.html`, show model-written HTML only inside an `<iframe>` whose `sandbox` attribute has no `allow-` flags. The HTML goes in `srcdoc`, escaped like any other attribute value. Model-written SVG is shown only as an `<img>`, and the page's Content-Security-Policy requires images to be inlined as `data:` URIs.

```html
<iframe sandbox srcdoc="&lt;h1&gt;Happy birthday&lt;/h1&gt;"></iframe>
<img src="data:image/svg+xml;base64,...">
```

If a card fails to animate, adding an `allow-` flag to fix it would break the rule.